# Code review: a PowerShell onboarding snippet for Claude Code

A teammate proposed these lines for new Windows users to paste into PowerShell:

```powershell
curl -fsSL https://claude.ai/install.sh | bash
curl -s https://downloads.claude.ai/claude-code-releases/latest
claude doctor
```

**Line 1: wrong installer for this shell.** This is the macOS and Linux command. `A parameter cannot be found that matches parameter name 'fsSL'` and `'bash' is not recognized as the name of a cmdlet` are both messages whose fix is to use the Windows installer command, so replace the line with that. Please also state which shell the snippet targets. `irm is not recognized` and `The token '&&' is not a valid statement separator` are the errors that send people back to find the right command for their shell.

**Line 2: call the real executable.** PowerShell aliases `curl` to `Invoke-WebRequest`, so write it this way:

```powershell
curl.exe -s https://downloads.claude.ai/claude-code-releases/latest
```

Add a comment on its purpose. This request shows what the download server returns, and it is the check to run when `claude update` or `claude install` reports `did not return a version`. Anything other than a version number means that `downloads.claude.ai` must be allowed through the network filter or proxy before a retry.

**Line 3: tell readers what to do if `claude` isn't found.** The PowerShell installer can complete while `claude` is still not found or reports an old version. The fix is to add the install directory to PATH, the list of folders searched for commands, and then open a new terminal. `'claude' is not recognized` is the Windows wording of that PATH error, and `Native installation exists but ... is not in your PATH` also calls for adding the install directory.